**Q: We have MDM and about three kinds of Claude Desktop users. A colleague says we need a bootstrap server because MDM can only push one config to everyone. True?**

No. Most MDMs support role-based distribution, and if one configuration or a few group-scoped profiles cover your fleet, MDM is the simpler way to deploy Claude Desktop. Three user types sounds like that case.

A bootstrap server, meaning an HTTPS endpoint you host that returns each user's configuration as JSON after authenticating them, makes sense in two situations: you have no MDM, or the settings vary too much for per-group profiles. Examples of the second are gateway credentials issued per user, model allowlists that differ by team, and OpenTelemetry attribution per user.